Printing the expiry of a file uploaded without `ExpiresInSeconds` yields Go's zero time value, which means the Claude Files API file has no expiry.

```go
meta, err := client.Files.Upload(ctx, anthropic.FileUploadParams{
    File: anthropic.File(f, "upload_me.txt", "text/plain"),
})
if err != nil {
    log.Fatal(err)
}
fmt.Println(meta.ExpiresAt) // zero time.Time: no expiry
```

The field being read is `ExpiresAt`, of type `time.Time`. This example uses Go SDK 1.65.0 or later without a beta header; with the old `files-api-2025-04-14` header, the value comes back only for files that have an expiry set.